The Server4Agent plugin for Claude comes with two components whose names differ only in capitalization. The first, written Server4agent, is a connector that connects to mcp.server4agent.com. The second, written server4agent in lowercase, is for building and hosting projects such as web pages, sites, apps, APIs, bots and scheduled jobs. Both appear under "What's included" on the plugin's Claude marketplace listing.